**Q: Designing a Claude API interview flow: one structured outputs schema for intake, a different one for the wrap-up, same conversation. What does the swap cost in latency?**

Two things. A new or changed schema has to compile, which is a one-time wait; a compiled schema stays cached only for a while after its last use. Separately, changing the format mid-conversation invalidates the prompt cache, the stored prefix that spares the model from processing earlier input as uncached tokens. Every uncached input token adds to the time to first token, so the wrap-up turn pays for that as well. If a single stable schema can cover both stages of the interview, it avoids both costs.